Delegation is one of the four Ds of the AI Fluency Framework, alongside Description, Discernment and Diligence. It involves three components: problem awareness, platform awareness and task delegation. Claude Academy's AI Fluency for Students course presents Delegation with these three parts when it introduces the framework, which is also known as the 4D Framework.